Halfway through an app update across a hotel group's offices, Samir plans to move all plugin server permissions into a new, tidier list and delete the old settings. Many front-desk computers still run an earlier version.

He should hold off on the deletion. In Claude Desktop on 3P, a `managedMcpServers` entry with `transport` set to `policy-only` connects to nothing and sets the tool policy of a plugin's MCP server, taking priority over `orgPluginSettings` for that server. An older version drops such an entry and applies `orgPluginSettings` instead, so the computers that have not updated still depend on the old settings.

Until all devices are updated, Samir follows two rules. He keeps the same permissions in `orgPluginSettings` as in his `policy-only` entries, and he does not deploy a `managedMcpServers` list made only of `policy-only` entries.